**Keeping the macOS Game Overlay shortcut while using Claude Code in VS Code**

On macOS Tahoe and later, the system's Game Overlay uses `Cmd+Esc` by default, so the Claude Code VS Code extension doesn't get that key press. If you would rather leave the system shortcut alone, move the extension to another key. Press `Cmd+K Cmd+S` to bring up VS Code's Keyboard Shortcuts editor, then look up the entry called `Claude Code: Focus Input` and give it a different key combination. When the search returns several rows for that command, set the identical binding on all of them.